**"Who gets it?"**

"Who gets it?" is the first of three questions that a Claude Enterprise administrator asks about each new Claude product, the others being "What does it carry?" and "Does it move risk?". It replays the access decision already made for earlier products. Answering it means considering two things: which groups have daily work that calls for the product, and in which phase of the rollout those groups should receive it.